Relatives, vendors and friends all edit the shared notes file for a wedding, and the couple's planning assistant on the Claude API needs each new version. The couple wouldn't expect Claude to obey whatever a vendor typed there, so the text should reach Claude only in a `tool_result` block, the block that carries a tool's output. This guards against indirect prompt injection.

There are two ways to do it when the file loads or changes. The app can tell Claude to read the file with a tool, leaving the file's text out of that instruction. Or the app can write the tool call itself:

1. Wait until the next user message is in place.
2. Append an `assistant` message with a `tool_use` block.
3. Append a `user` message whose `tool_result` block holds the file's text.

Both routes only append, so on models with preserved thinking the earlier messages stay unchanged.